An engineering lead is tired of rewriting instructions every time his team tries a different AI vendor, since each model seems to need its own workarounds. He wants to know whether that effort has ever decided another company's choice.

It was a key factor for Fundamental Research Labs, according to Anthropic's case study of its spreadsheet tool Shortcut. After the lab tested multiple model providers against its benchmark pipeline, Claude became the only model in production for Shortcut. Other models required rounds of prompt engineering and benchmarking to work around model-specific behavior, while swapping in Opus required none. "There's very little Claude-specific prompting we have to do," said Nico Christie, who leads Shortcut. The later move to Claude Opus 4.6 was also made with no prompt changes.